**Different rules for different laptops, without a pile of files**

Mei runs endpoint management at a logistics firm. She maintains several hand-edited policy files for Claude Code, one per kind of device and team, and a script that copies the right one onto each laptop. She would prefer that the rules be worked out on the machine itself.

Claude Code's managed setting `policyHelper` fits this. It names an executable that the administrator deploys and that computes managed settings at startup, so policy can come from device posture, identity, or a remote service instead of a static file.

```json
{
  "policyHelper": {
    "path": "/usr/local/bin/claude-policy"
  }
}
```

Claude Code runs the helper before it accepts the first prompt and treats the settings it emits as the managed settings for the session. The key works from the macOS plist, the Windows HKLM registry, or the managed settings file.